**Waiting for a message that never arrives**

Ben leads a data engineering team at an insurer on Claude Enterprise. His IT department said last week that he would be able to run reports on how his team uses Claude, and he has been checking his inbox for an invitation ever since.

No invitation is coming. People who are given delegated access to smart reports, which lets non-admins run usage reports on assigned groups, departments, or cost centers, aren't notified. Ben's access may already be in place.

To check, he clicks his name in the lower left corner in Claude and goes to **Analytics > Smart reports** (claude.ai/analytics/insights). For whoever grants access through **Manage access**, the lack of a notification means telling each new delegate directly and passing along that path.